**Fresh clone of anthropic-sdk-python. How do I get a dev environment going?**

From the root of the anthropics/anthropic-sdk-python repository, run the bootstrap script:

```sh
$ ./scripts/bootstrap
```

The project manages its dependencies with `uv`, and its CONTRIBUTING.md gives the reason: uv automatically provisions a Python environment with the expected Python version. If you would rather handle the tool yourself, install uv manually and then sync the dependencies:

```sh
$ uv sync --all-extras
```

Either route sets up the uv-based environment for working on the Anthropic SDK for Python.